**We're designing the screen around our "Get verified" button. Should it show a spinner until Anthropic hands the user back to us?**

Skip the spinner, because nothing will ever end it. When an end customer opens an enrollment link and links their Claude Platform user profile in Anthropic's Verification Portal, the portal keeps them there. It shows **Profile linked**, and they can go on to view programs and apply for them. There is no redirect to your product, and Anthropic sends your platform no notice that the link was made. The return trip is up to your interface. Put a line next to the button such as "Come back to this page once you've finished in the Verification Portal," so the customer knows the next move is theirs.